`/cd` is a slash command that Claude Code, Anthropic's agentic coding tool, added in version 2.1.169. It moves the current session to a new working directory. The move happens without breaking the prompt cache mid-session, so a session that is already under way can change directories and keep its prompt cache intact.